**Four CRDs and one manifest per environment**

Deciding whether a GKE cluster running self-hosted Claude Managed Agents needs the sandbox migration means searching for `v1alpha1` in two places. On the cluster side, four Agent Sandbox custom resource definitions record their stored versions. On the install side, every environment's Helm manifest contains a `SandboxTemplate` object whose API version you read. Use each environment's release name and namespace in the last command.

```bash
kubectl get crd sandboxes.agents.x-k8s.io -o jsonpath='{.status.storedVersions}'
kubectl get crd sandboxclaims.extensions.agents.x-k8s.io -o jsonpath='{.status.storedVersions}'
kubectl get crd sandboxtemplates.extensions.agents.x-k8s.io -o jsonpath='{.status.storedVersions}'
kubectl get crd sandboxwarmpools.extensions.agents.x-k8s.io -o jsonpath='{.status.storedVersions}'
helm get manifest cma --namespace cma
```